**Routing one conversation between models**

A router that hands some turns to another model and later brings the conversation back to Claude Opus 5.6 should transmit the full history on every request. The other model won't see the reasoning Claude Opus 5.6 produced, because the API drops it from those requests, but keeping it in the history preserves it for the return. Code built around Claude Opus 5.5 may expect otherwise, since several models can pick up that model's reasoning. The content affected by this model switch behavior is the thinking blocks.